**Q: `detect-breaking-changes` passed on my anthropic-sdk-rust PR, where I changed a default value. So there's nothing to flag, right?**

There is something to flag. In the repository of the Anthropic SDK for Rust, `detect-breaking-changes` compiles a use of every public item of the base, and that includes hand-written items as well as generated ones. What it misses is what a function does.

The repository's CLAUDE.md names two such blind spots: changed defaults and newly rejected inputs. It tells contributors, "Call those out yourself." Your changed default is one of the two, so a passing check says nothing about it.